**Before I load anything on Kubernetes, what do I set up?**

*First time checking a backup for self-hosted Claude Managed Agents on Kubernetes. I have the dump and its key, but nowhere to load it.*

The test loads the backup into a second database, which you create first. Open the server values file and find the connection string in `migrate.database.url`. If that setting isn't set, use `database.url`. The string gives you two names: the database (`<database>`) and the role (`<role>`).

Next, connect to the `postgres` database as a database administrator and create the target:

```sql
CREATE DATABASE <database>_restored OWNER <role>;
```

Substitute both names from the connection string. Your deployment keeps running throughout. Don't start a server on the new database, because it would rerun the backup's unfinished turns.